The operations lead at an investment firm has been asked to explain to the deal team, step by step, what happens when they hand Claude a write-up on a company for sale. She wants the sequence before she rolls out a new tool.

In Anthropic's private-equity plugin, part of the anthropics/financial-services repository, the `deal-screening` skill lays out a four-step workflow:

1. **Extract Deal Facts** from the CIM (confidential information memorandum), teaser or description.
2. **Screen Against Criteria**, meaning the fund's own investment criteria.
3. **Quick Assessment**, which includes a verdict, a bull case, a bear case and questions for a first call.
4. **Output**, a one-page screening memo.

The facts pulled in step one are what step two compares with the fund's targets. The process ends in a memo that can go to partners.